**Can I push an "Admin Console only" key through our MDM profile as a workaround?**

No. For Claude Desktop on third-party (3P) deployments, only the Enterprise Admin Console can set a configuration key labeled "Admin Console only". Claude Desktop ignores such a key in each of the other three places that normally carry configuration:

- an MDM (mobile device management) profile,
- the local configuration file,
- the response from a bootstrap server, the endpoint that returns a per-user config overlay.

Writing the key into your profile therefore changes nothing on the device. To use it, set it from the Enterprise Admin Console.